Availability of the Claude Academy enrollments endpoint, an Admin API feature that lists members' records in Anthropic's courses on using Claude, is restricted to Claude Enterprise organizations. An Enterprise organization that has HIPAA readiness enabled can't use it. Every call also has to be made with an Enterprise Admin API key, and that key must have the `read:academy` scope.